State, the record that Terraform keeps of what it manages, holds your Anthropic Terraform provider (beta) configuration values as plain text. Write-only arguments are the exception and are never stored. Plan output shows the same values that state holds, which means they also appear in any pull-request comment or CI log that carries a plan. Marking a value as sensitive removes it from plan output, though not from state.